The `-a, --all` flag on the Claude Code command `claude plugin disable` switches off installed and synced plugins in one run, apart from any that your organization requires and the dependencies of those.

```bash
claude plugin disable --all
```

It can't be combined with a plugin name or with `--scope`. The command needs either a name or this flag: given neither, it prints `Please specify a plugin name or use --all to disable all plugins` and exits `1`.